**Q: Just wrote my Claude Security workflow file for GitHub Actions. How do I test that it catches something?**

Open a pull request that adds the workflow file, and make sure it is not a draft. To see a finding fail the check, take code that your product actually runs and add an obvious flaw to it. The Claude Security plugin's CI documentation suggests a shell command built from a request parameter. Placement matters, because a flaw in unused code can go unreported. Keep the test flaw out of preview deployments, and remove it before you merge the pull request.